When an app has joined a Zoom meeting on Windows but receives no raw video, a short experiment is to start raw recording and then subscribe to a video stream. The Zoom plugin's Meeting SDK troubleshooting guide writes it in four statements, to be placed only after the meeting has been joined successfully:

```cpp
IMeetingRecordingController* recordingCtrl = meetingService->GetMeetingRecordingController();
recordingCtrl->StartRawRecording();

IZoomSDKVideoSource* videoSource = rawDataHelper->GetRawdataVideoSourceHelper();
videoSource->subscribe(userId, Raw_Video_On);
```

Recording starts through the `IMeetingRecordingController` supplied by the meeting service, and the subscription goes through the `IZoomSDKVideoSource` supplied by the raw data helper.